Researchers at Ingrid's lab reach their compute cluster with Kerberos sign-in and a carefully tuned `ssh_config`. From a Mac terminal it worked, but remote Code sessions in the lab's third-party (3P) deployment of Claude Desktop did not pick up that setup.

Claude Desktop v2.110.0 (2026-09-15) changed the default for 3P deployments. SSH connections in Code sessions on macOS and Linux were changed to run through the OpenSSH `ssh` program on the device, so the organization's own SSH setup applies, for example Kerberos sign-in and `ssh_config` options. Ingrid's macOS and Linux machines get this by default after updating to that version. An administrator who prefers the earlier behavior can set `sshTransport`, a beta setting, to `builtin`, which keeps the app's built-in SSH library.